**Q: Installing plugins with the Claude Code Base Action: how?**

Two optional inputs on `anthropics/claude-code-base-action@beta` handle it. The `plugins` input takes the names of the Claude Code plugins to install. The `plugin_marketplaces` input takes the Git URLs of the plugin marketplaces to install. Both are newline-separated lists, so each plugin name or marketplace URL goes on its own line within the input's value. The difference lies in what each line holds: a plugin name for `plugins`, and a Git URL for `plugin_marketplaces`. Each input defaults to an empty string.